**Q: Which command shows per-skill cost and usage?**

That is `/skill-doctor`. The single-agent-loop skill in Anthropic's single-agent-loop-kit repository says it shows two things: what each skill costs and how often each skill is used. The single-agent-loop skill moves a system of subagents toward one agent loop that loads skills and tools on demand, and it lists `/skill-doctor` among the six commands its steps hand off to. The similarly named `/skill-creator` has a different job: according to the same skill, it is a plugin that writes and audits skills.